**A type mix-up to avoid when batching Claude requests in Rust**

Each request in a Message Batch needs a model, messages and a `max_tokens` value, so it is tempting to describe one with `MessageCreateParams`. The Anthropic Rust SDK gives batched requests to the Claude API a dedicated type for this job. Import it from `anthropic::types::messages::batches` under the name `BatchCreateRequestParams` and use its builder:

```rust
use anthropic::types::messages::batches::BatchCreateRequestParams;

let params = BatchCreateRequestParams::builder()
    .model("claude-opus-5-6")
    .messages([MessageParam::user("Summarize Hamlet")])
    .max_tokens(16000)
    .build();
```